**We run several InHeat projects. Am I right that /project-health in the InHeat Control plugin gives one daily roundup across all of them?**

No, on both counts. The `/project-health` command in the InHeat Control plugin for Claude produces a weekly health report, not a daily one, and the report covers one InHeat project rather than all of them. The Claude marketplace listing describes it as "Weekly health report for one InHeat project". The command ships with the Inheat Control connector and the "control" skill as the plugin's three components. The plugin lets you ask about buildings, apartments and controllers managed in InHeat Admin; it is read-only and is for InHeat customers in the European Union.